Two features used together in one workshop program do not share a release status. One is generally available and one is in beta, as the Building blocks README in Anthropic's `anthropics/cwc-workshops` repository reports for `01_code_execution.py`. The beta feature, identified as `files-api-2025-04-14`, is the Files API, which handles the file upload. The generally available one is code execution, which runs Claude's code in Anthropic's sandbox.